A marketing manager at a logistics firm wants her company's scattered style notes turned into one guideline document, and she asks what shape the finished result would take. The Brand Voice plugin, built by Tribe AI for Claude Cowork and kept in Anthropic's knowledge-work-plugins GitHub repository, answers this in its guideline-generation skill. That skill includes the Brand Guidelines Output Template, a file named `guideline-template.md`, which gives the complete structure for generated brand voice guidelines as raw markdown to copy and fill. Every part is filled from discovered and analyzed sources. When nothing was found for a part, the template says to omit it instead of including an empty placeholder. If her materials hold no data on competitors, for example, her document drops that part and shows no blank heading.